**Q: When should my app refresh a Zoom access token? Can I catch the 401 and do it then?**

Refresh ahead of expiry. The OAuth token lifecycle guide in the partner-built Zoom plugin, found in Anthropic's knowledge-work-plugins GitHub repository, recommends a 5-minute buffer: once less than five minutes remain on the 1-hour access token, the app refreshes it.

```javascript
if (expiresIn < 300000) {
  await refreshToken();
}
```

Here `expiresIn` is the time left in milliseconds, so 300000 equals 5 minutes. The guide also shows the approach you describe, where the code makes the API request, catches an error with `err.status === 401` and only then calls `refreshToken()`. It marks that version as wrong, with the comment "Too late!"